# How to shortlist an open-source or self-hosted option for MCP Enterprise-Managed Authorization

The MCP Enterprise-Managed Authorization flow needs one product to issue the ID-JAG (Identity Assertion JWT Authorization Grant) and one to accept it in return for an access token. The same product may do both. These steps compare Athenz, ThunderID, AuthPlane and the Janssen Project.

1. **Write down the roles to fill.** A team whose identity provider already issues ID-JAGs needs only an acceptor. A team starting from nothing needs both roles.

2. **For accepting only, consider AuthPlane.** It is a self-hosted authorization server built for MCP, labeled Available for accepting. ID-JAGs arrive through the JWT bearer grant, which has been on by default since v0.2.0.

3. **For both roles from an open-source project, compare Athenz and ThunderID.** Each is Available for issuing and for accepting. In Athenz the ZTS component does the work, with token exchange for issuing and the JWT bearer grant for accepting. ThunderID, an IAM project of LF Decentralized Trust, needs version 1.0 or later, and its dedicated Enterprise-Managed Authorization guide covers both sides.

4. **If Janssen is in use, turn the feature on.** The Janssen Project has been Available in both roles since 2.2.0, yet the support stays off until the `identity_assertion_authz_grant` feature flag is enabled.

5. **Record the draft revision.** ID-JAG is defined in the IETF draft `draft-ietf-oauth-identity-assertion-authz-grant`, and implementations track different revisions. Janssen targets revision 04. For the other products, find the targeted revision in the vendor's documentation.